An engineer at a ski-resort lift-status service is filling in a planning card for letting customers' Claude agents sign in as themselves. The card has three blanks: release stage, how to get in, and what happens to test sessions.

The feature is workload authorization grants in Claude Managed Agents, where Anthropic sends an authorization server a short-lived JWT identifying an agent and its organization. It is in beta on the Claude API and uses the `managed-agents-2026-04-01` beta header. Testing a server requires requesting access at https://claude.com/form/workload-authorization-grants.

For the third blank, sessions are stateful resources, and their transcripts persist until the engineer deletes them. The feature is not eligible for zero data retention (ZDR). The one exception is self-hosted Managed Agents under Legacy ZDR.